**Let Claude use it**

**Let Claude use it** is a control in the iOS Simulator pane of Claude Code Desktop, which is in public beta on macOS. It applies to a simulator that you attached for your own taps while keeping Claude's access off, by clicking **Attach simulator** and cancelling on the permission screen. Clicking **Let Claude use it** gives Claude access to that device, and with access Claude can receive screenshots of it and app debugging data.